A two-person team launching a chess-coaching site needs one new workspace for staging and wants to retire an old one. Writing a script for a one-time chore seems excessive to them.

Claude Platform on AWS offers console routes alongside the Admin API. A workspace, identified by a `wrkspc_...` ID, can be created, updated or archived in three ways:

- Through the Admin API, for example `POST /v1/organizations/workspaces` with the `CreateWorkspace` IAM action
- In the AWS Console
- In the Claude Console, for a user with the Admin role

The teammate who holds the Admin role makes both changes in the Claude Console, and the AWS Console would also serve. If the team later brings an encryption key, it can register and attach that key in the Claude Console too.